A product designer has a promotion conversation next month and realizes she cannot name half of what she shipped this year. Her work is scattered across chat threads, tickets, code reviews and calls, and she never kept a log.

Find Your Great, listed on the Claude marketplace, addresses this gap. Its tagline reads: "Understand your work impact — ask about what you actually did, decided, and changed." According to its listing, the product turns work a person already does into a record of what they have accomplished. It connects to Slack, GitHub, Linear and the person's meetings, then works out three things: what they worked on, what they decided, and what changed as a result. Because the record comes from activity in those tools, the designer needs a Find Your Great account and at least one connected work integration before Claude has anything to read.